**All our client apps are switched off. That guarantees a freshly unpaused agent does nothing, doesn't it? It's on a self-hosted Claude Managed Agents server.**

No, switching off clients leaves at least two triggers in place that need no message.

The first is scheduled deployments. The agent's deployments begin starting sessions again after the unpause, so pause or archive any that you don't want running.

The second is workflow runs. When a run ends after the unpause, for example by reaching its time limit, the agent can start a turn unprompted. To prevent it, end the runs of each session and wait until they have left the list of open runs.

Handle both before you send the unpause request.